# Timeline: A Cloud Recording from Setup to Session Leave

This timeline follows the Windows Video SDK cloud recording example in the partner-built Zoom plugin, part of the anthropics/knowledge-work-plugins repository.

**1. Construction.** The example declares `MyDelegate : public IZoomVideoSDKDelegate` to receive session callbacks. Given an `IZoomVideoSDK*`, the constructor creates a `RecordingManager`, the example's wrapper for recording control, and holds it as a member.

```cpp
MyDelegate(IZoomVideoSDK* sdk) {
    m_recordingManager = new RecordingManager(sdk);
}
```

**2. Joining.** The plugin's guide attributes a recording that doesn't start to a session that is not fully joined, and its fix is to wait for `onSessionJoin`. The example starts from that callback, provided that the check passes.

```cpp
void onSessionJoin() override {
    // Start recording when session begins
    if (m_recordingManager->CanStartRecording()) {
        m_recordingManager->StartRecording();
    }
}
```

**3. Consent.** As recording starts, participants may be required to consent. The `onCloudRecordingStatus` callback supplies an `IZoomVideoSDKRecordingConsentHandler` pointer named `handler` for this purpose. With `handler->accept()` the user accepts the recording, while `handler->decline()` declines it and takes the user out of the session.

**4. Status changes.** The same callback reports a `RecordingStatus`, for which the guide gives five values. `RecordingStatus_Connecting` means a connection to the recording service is in progress, and `RecordingStatus_Start` means recording has begun. A paused recording is `RecordingStatus_Pause` and a stopped one is `RecordingStatus_Stop`. When full storage ends the recording, the value is `RecordingStatus_DiskFull`.

**5. Leaving.** The `onSessionLeave()` override asks whether a recording is active and stops it only in that case.

```cpp
void onSessionLeave() override {
    // Stop recording before leaving
    if (m_recordingManager->IsRecording()) {
        m_recordingManager->StopRecording();
    }
}
```